The 25-thread cap on a Claude Managed Agents (beta) session limits how many child threads, the isolated event streams where delegated agents work, it can hold at once. A roster of delegates facing more than 25 pieces would have to process them in batches. For that reason, any task above the cap always calls for a dynamic workflow run, in which the server executes an agent-written program that runs many agents in phases. Workflow runs require the `multiagent_20261001` type, unavailable on Amazon Bedrock.